**Whose time is Claude Sonnet 5.6 estimating?**

Hand Claude Sonnet 5.6 a task, and any duration it quotes usually describes the case where the model performs that task itself. To get a timeline for a team of engineers, for example, the prompt should ask for the timeline and identify the team as the ones doing the work. This belongs to the wider job of reviewing prompts during migration, since directions tuned for another model may not behave the same way on Claude Sonnet 5.6.